**Q: One global page-size constant for our client library?**

I maintain an internal wrapper for the Claude Compliance API and would love a single `MAX_LIMIT`. What number goes there?

**A:** No single number fits, because each list endpoint has its own `limit` range. Make the value per endpoint and take it from the parameter constraints on that endpoint's Compliance API reference page. If you exceed it, the 400 `invalid_request_error` tells you the ceiling:

```text
limit: Input should be less than or equal to 1000
```

Read the 1000 as the maximum of the endpoint that produced this message. A different endpoint reports its own maximum in the same spot, so don't carry the figure over.